Six processes are on Kwame's list this controls cycle, including order-to-cash, payroll and procurement. After documenting the first one with Claude Cowork, the SOX program manager realizes he doesn't want to supply the company's matrix template and writing conventions again for each of the remaining five.

A project in Claude Cowork suits anyone documenting several processes in one cycle. Kwame creates it from the parent Controls folder, the one that contains process folders such as `Controls / Order-to-Cash`, and not from a single process's folder. With the project built at that level, the risk and control matrix (RCM) template and the house style stay attached as he moves from one process to the next. For just one process, giving Claude access to that process's working folder in the Claude desktop app is the setup he needs.